An analyst at a retail consultancy is writing a briefing on AI assistants in e-commerce. Her client wants to know which language model sits behind the assistant that Shopify merchants see in their dashboards, and what job that model does.

The assistant is Sidekick, and at the time of Anthropic's case study on Shopify it used Claude Sonnet 4.5. The model's job, as the case study described it, was to orchestrate complex reasoning chains that would typically require technical expertise. For her briefing, the analyst should tie the model name to that case study's time frame, since it describes what Sidekick was running then. The case study also noted that Sidekick keeps improving through rapid model updates, and that Shopify runs Claude on Google Cloud.